Every extra tool taken from an MCP server adds more untrusted text to the model's context: a name, a description, and the results of its calls. That text can affect what the agent does with its other tools, `bash` on the worker host included. When a self-hosted sandbox worker wraps the server for Claude Managed Agents (beta), a read-only reporting agent has no reason to carry the server's update and delete tools. Leave them out, and write `custom` declarations only for the tools the agent is meant to call.